Professionals are trained to verify everything, and the Kepler team draws a design rule from that habit. Traceability of results to their origins, which the team calls provenance, must shape a whole system rather than be attached as a final step. Kepler, which builds the Claude-powered research platform Kepler Finance, titles this rule "Build for provenance from day one" among the best practices that Anthropic published on April 30, 2026.